**I left Claude Code running overnight through `srt claude`. It finished cleanly. Is there anything I should check afterward?**

Yes. After an unattended Claude Code run inside the sandbox runtime (`@anthropic-ai/sandbox-runtime`, a beta research preview that wraps the whole process in OS-level isolation), go through the paths you left writable and review them.

On Linux and WSL2, extend the review to anything the session created. There the runtime builds its list of denied writes once, at launch, so it does not cover what appears later through `git init`, `git clone`, or scaffolding. On macOS the denies are checked at the moment of each write, so they also cover nested files and repositories created during the session.